**Q: Does Haiku work over MCP tunnels, or only the newest big models?**

Haiku works. MCP tunnels on Claude Platform (research preview), which connect a workspace to private Model Context Protocol servers, support models from five families:

- **Haiku:** `claude-haiku-5-5`, `claude-haiku-4-5-20251001`
- **Sonnet:** `claude-sonnet-5-6`, `claude-sonnet-5-5`, `claude-sonnet-5`, `claude-sonnet-4-6`
- **Opus:** `claude-opus-5-6`, `claude-opus-5-5`, `claude-opus-5`, `claude-opus-4-8`, `claude-opus-4-7`, `claude-opus-4-6`, `claude-opus-4-5-20251101`
- **Mythos:** `claude-mythos-5-2`, `claude-mythos-5-1`, `claude-mythos-5`, `claude-mythos-preview`
- **Fable:** `claude-fable-5-2`, `claude-fable-5-1`, `claude-fable-5`

Earlier versions such as `claude-sonnet-4-6` and `claude-opus-4-5-20251101` are included, so support isn't limited to the latest releases. Match your model ID exactly against this list, including the date suffix on `claude-haiku-4-5-20251001`.